A game developer, Idris, has an asset-packing command that prints pages of progress bars. He wants Claude Code to see a short placeholder and a brief remark in place of the flood.

A `PostToolUse` hook matched to the `Bash` tool can swap the result before it is sent to Claude. Such a hook runs after the command completes and returns JSON like this:

```json
{
  "hookSpecificOutput": {
    "hookEventName": "PostToolUse",
    "additionalContext": "Additional information for Claude",
    "updatedToolOutput": {
      "stdout": "[redacted]",
      "stderr": "",
      "interrupted": false,
      "isImage": false
    }
  }
}
```

`updatedToolOutput` is the replacement, and it mirrors the object that `Bash` returns: `stdout`, `stderr`, `interrupted` and `isImage`. Idris puts his placeholder text in `stdout`. With a mismatched shape, Claude can get the original output instead. `additionalContext` carries his remark, which lands in Claude's context alongside the result. The command itself has already run.